Organization membership in Claude for Government is exclusive: a user never belongs to more than one organization at a time. An organization is a group of users sharing a seat pool and a set of policies, and an agency's tenant can contain several of them. However many organizations the agency creates, each user is a member of at most one at any moment.